A working curl test for a subtitle-timing tool is being turned into Rust. The developer sees `bedrock-2023-05-31` in the curl JSON and hunts for a place to put it among the Rust request parameters.

That string is the Bedrock API version, and its location on Amazon Bedrock's `bedrock-runtime` endpoint depends on who makes the call. A raw curl request to the InvokeModel API carries it as a body field, spelled with an underscore:

```json
{
  "anthropic_version": "bedrock-2023-05-31",
  "max_tokens": 1024,
  "messages": [{"role": "user", "content": "Hello, world"}]
}
```

The Anthropic Rust SDK takes it on the client, as a default header spelled with a hyphen:

```rust
let client = bedrock::ClientBuilder::from_env()
    .region("us-west-2")
    .default_header("anthropic-version", "bedrock-2023-05-31")
    .build()?;
```

The header is required for Claude models numbered 4.6 or lower, such as Claude Opus 4.6. They don't support `2026-10-21` on Bedrock, and sending that version can return a 400 error.